Grace, a student learning the command line, launched her coding session without trouble, but her very first question failed with "There's an issue with the selected model". Her shell history shows a typo:

```bash
claude --model sonet
```

Claude Code doesn't reject a mistyped model up front when the value comes from the `--model` flag, the `ANTHROPIC_MODEL` environment variable or the `model` setting. The session starts, and the error arrives with the first request. A clean startup therefore doesn't prove the name is valid.

On the Anthropic API, a warning can suggest the closest name, provided the value nearly spells a model name or alias and doesn't start with `claude-`. Grace's `sonet` meets both conditions, while a typo in a full name beginning with `claude-` would not. She relaunches with the correct alias:

```bash
claude --model sonnet
```